Receiving `slack_channel_set_up_settings_conflict` from the Claude Tag API (beta; Claude Enterprise organizations only) means that some other change overlapped a Slack channel setup request. The request returned status `409` and stored no setting, apart from the reply mode exception. The channel ID in `error.details.slack_channel_id` is not dependable here, because the overlapping change might have removed or replaced the channel. If the setup is still wanted, send the request again.